**Q: I thought a dream in the Claude API reads only past sessions. Are sessions the only kind of input?**

They aren't. In the beta Dreams API, an input is a source that a dream reads, and there are two kinds. The type `BetaDreamInput` is either `BetaDreamMemoryStoreInput`, for a memory store, or `BetaDreamSessionsInput`, for a set of sessions.

Both kinds match what a dream does: it is an asynchronous job that uses past sessions to produce a reorganized version of a memory store. Inputs are separate from the dream's `outputs`, whose entries reference the memory store holding the result.